**Decision guide: does a practice need `/litigation-legal:matter-workspace`?**

The litigation-legal plugin from Anthropic's claude-for-legal repository includes matter workspaces, each of which keeps one client's or engagement's context separate from all others. They are off by default, and whether to turn them on depends on how many clients the practice serves.

**In-house counsel with one client.** Workspaces are not needed. In-house users run at practice level only, and `Enabled` shows `✗` under `## Matter workspaces` in the practice-level CLAUDE.md (the practice profile). If such a user invokes the command anyway, the skill tells Claude not to raise an error, since the disabled state is the expected one for in-house users. Claude is to explain that workspaces are off and that the plugin works from practice-level context automatically.

**In-house counsel who wants a look at one matter.** The relevant command is a different one, `/litigation-legal:matter-briefing [slug]`. It takes no subcommand and produces a briefing on a specific matter, which is useful for in-house portfolio review. It does not replace `/matter-workspace`, where workspace management lives.

**A solo, small-firm or large-firm practitioner.** These are the users the skill was written for. It describes itself as the thin file-management layer that stops context from one matter leaking into another. Workspaces turn on at cold-start, the plugin's setup interview, for private-practice users.

**A multi-client practitioner whose workspaces are off.** The skill's suggested fix is to re-run the interview and select a private-practice setting:

```
/litigation-legal:cold-start-interview --redo
```

Editing the `## Matter workspaces` section in the practice-level CLAUDE.md also turns them on.